Sometimes the person answering setup questions for a plant does not know a rate, and an assumed figure is recorded with its assumption. Pricing can go ahead on that figure, since the plant provided it, has seen it and owns it until the true rate comes in. The condition is labelling: "placeholder rate — not confirmed" goes on each affected line and on the sheet. The quote-build skill of Claude for Manufacturing calls a rate recorded this way at onboarding a marked placeholder.